To check whether her click code works, Sunita, who automates a pharmacy's label-printing PC, keeps starting full conversations with Claude and hoping it chooses to click. She wants one repeatable call that needs no request to the API.

A driver for the beta computer toolset in the Anthropic Python SDK can be tried offline. She builds a `BetaToolUseBlock` (from `anthropic.types.beta`) by hand, the same kind of block that carries a model's tool call, and passes it to `tool_result()` on `desktop`, the instance of her `BetaAbstractComputerToolset20260801` subclass.

```py
from anthropic.types.beta import BetaToolUseBlock

result = desktop.tool_result(BetaToolUseBlock(
    type="tool_use",
    id="toolu_1",
    toolset_name="computer",
    name="left_click",
    input={"coordinate": [640, 360]},
))
```

The `name` picks the tool and `input` holds its arguments, with the coordinate given in screenshot pixels. A refusal or failure comes back as an `is_error` result, which her test can check.